An outcome rubric in Claude Managed Agents (beta), the markdown criteria that a grader applies to an agent's artifact, can cover both the substance of the work and the format of the deliverable. An example DCF rubric mixes the two. The first two lines below check content, and the third checks how the result is packaged:

```markdown
- Terminal growth rate does not exceed long-term GDP growth
- COGS and operating expenses are modeled separately
- All figures are in a single .xlsx file with clearly labeled sheets
```